**Your own marketplace and organization-wide rollout**

A developer's own marketplace for Claude Code is one of two ways to share a Claude plugin without a public listing. The other is rolling the plugin out to the developer's whole organization. Both routes are alternatives to submitting to Anthropic's directory, the catalog at claude.ai/directory where people browse plugins and connectors inside Claude.